**Catching exceptions from the fallback model on non-streaming Claude calls**

Error handling around a non-streaming call should expect failures from the fallback model as well as from the first one. In Java, TypeScript and Python, an error on the retry after a refusal is raised to the caller. PHP and Go also raise, but a 400 on a retry that had a credit token first earns a single resend with the token removed. These rules belong to the beta client-side refusal fallback middleware in the Claude SDKs.